**`claudeCode.respectGitIgnore`**

`claudeCode.respectGitIgnore` defaults to `true` in the Claude Code VS Code extension. It excludes files matching `.gitignore` patterns from two places: @-mention suggestions for workspace-relative paths, and selection context in the chat panel. For selections, VS Code's `search.useIgnoreFiles` must be on as well, which is the default, and the extension then adds at most the file's path. The selection filter covers the chat panel only, so the Claude Code CLI in the integrated terminal can still receive text selected in these files.